Enterprise Frontier Safeguards (EFS) approval is Anthropic's decision about one customer's user profile on Claude Platform. A platform asks for that decision by onboarding the customer. The approval matters for traffic: as long as the user profile doesn't have it, Anthropic can refuse that customer's requests when they are sent in a workspace with EFS on.